A cell lead has been asked to verify that the names on the floor drawing line up with the names in the plant's records, and he only knows his own area well. The floor-view setup in the Claude for Manufacturing daily-production-report skill lists what was read in one table per zone or area, in the drawing's own order, never as one long list. Each machine gets a row with the label verbatim, the read mark (`clear` or `unsure`), the position in plain words ("Cell B, upper left"), and the proposed asset match. The match shows both spellings verbatim, as in `Haas VF4 #2` → `HAAS-VF4-02`, and gives the reason: name, cell, or both. Candidate assets come from the consolidated dataset's asset list, not from memory of earlier runs.